A bakery owner has a daily digest from Claude on her iPad Home Screen. She connected a new app to Claude last week, and its content turned up in the digest without any approval prompt. She now wants the digest to end.

Her digest is a custom widget in Claude for iOS (beta on Pro, Max, and Ultra) fed by a scheduled task. A widget that gets an app's content from a scheduled task or a chat doesn't ask for access. A scheduled task can use most apps connected to Claude, including ones connected later.

To stop new content, she deletes the task, which is listed under Scheduled. Deleting the widget removes its content from the widget, but copies may still be in other places, for example the chat where she made it.